Moving a Claude API request from an earlier web search or web fetch version to a `_20260209` version changes who calls the tool by default. The earlier versions start out callable directly by Claude, whereas the `_20260209` versions start out callable only from within a code execution container. A developer can permit direct calls (`"direct"`), container calls (for instance `"code_execution_20260120"`), or the two together, by setting `allowed_callers` on the tool.